An engineer building a research helper for a museum has instructions that run over several lines. Later drafts will mention dollar prices, and she worries that the shell will treat a `$` as the start of a variable.

With the `ant` CLI for the Claude API, she can put the body in a heredoc, a block of text in the script that the shell feeds to stdin. It is a convenient carrier for multiline YAML. Quoting the delimiter, as in `<<'YAML'`, turns off variable expansion within the block:

```bash
ant beta:agents create <<'YAML'
name: Research Agent
model: claude-opus-5-6
system: |
  You are a research assistant. Cite sources for every claim.
tools:
  - type: agent_toolset_20260401
YAML
```

This command creates an agent, a beta resource. More lines of instructions go under `system: |`, and the quoted delimiter keeps the shell from expanding variables in them.